Pensive's AI grader calibration is a process for teaching its Claude-powered grader to grade the way a given instructor would. The system processes all submissions, clusters them by common mistakes, and presents representative samples with preliminary AI grades. Instructors then modify the rubric and provide feedback. Co-founder Yoonseok Yang described the problem that calibration addresses: "Often instructors start grading without a clear rubric."